**Can a Sonnet 5.5 or 5.6 request list an Opus model as its refusal fallback?**

Not in the array form of server-side refusal fallback, the beta Claude API option in which a request names the models that may serve it after a decline. A `claude-sonnet-5-5` request may name only `claude-sonnet-5`. A `claude-sonnet-5-6` request may name only `claude-sonnet-5-5` and `claude-sonnet-5`.

For `claude-sonnet-5-5`, the properties on a `client.Beta.Messages` call in the Anthropic C# SDK therefore look like this:

```csharp
Model = "claude-sonnet-5-5",
Fallbacks = new([new("claude-sonnet-5")]),
Betas = ["server-side-fallback-2026-07-01"],
```

Server-side fallback is documented only for the Claude API and Claude Models on Google Cloud (Anthropic managed).